**I annotated our Kubernetes service account on GKE. Is that the whole job for federating to the Claude API with Google tokens?**

The annotation is one of two GKE steps. GKE Workload Identity must also be enabled on the cluster. Then the annotation binds the Kubernetes service account to a Google service account, identified by its email:

```yaml
apiVersion: v1
kind: ServiceAccount
metadata:
  name: inference-worker
  namespace: prod
  annotations:
    iam.gke.io/gcp-service-account: inference-worker@my-project.iam.gserviceaccount.com
```

With both in place, the GKE metadata server returns a Google-signed token like the ones on Cloud Run and Compute Engine. The `https://accounts.google.com` issuer, the `email` claim and the fetch URL all match. Anthropic's Workload Identity Federation setup is therefore unchanged for GKE: register the Google issuer, create a service account, and add a federation rule matching `sub` and `email`.